**Q: Minimum data model for a discovered skill?**

Three fields per record in an Agent Skills client:

| Field | Where it comes from |
| - | - |
| `name` | The `SKILL.md` frontmatter |
| `description` | The `SKILL.md` frontmatter |
| `location` | The absolute path to the `SKILL.md` file |

Keep the records in an in-memory map keyed by `name`, which gives you fast lookup when a skill is activated. Note that `location` points to the file itself, for example `/home/user/.agents/skills/pdf-processing/SKILL.md`, and that it is an absolute path. These three are the minimum. Storing the markdown body at discovery time is an optional addition, since you can also read it from `location` at activation.